**Which members accept which target**

`left_click`, `right_click`, `middle_click`, `double_click`, `triple_click` and `hover` are the six members of Claude's browser use tool (`browser_toolset_20260801`) that take both kinds of target: a viewport-pixel coordinate or an element reference (ref) from `read_page` or `find`. The remaining location-based members take one kind only. Coordinates are the sole option for `left_click_drag` (in both `from` and `target`), `left_mouse_down`, `left_mouse_up`, `mouse_move` and `scroll`. Refs are the sole option for `scroll_to`, `form_input` and `file_upload`.